# How to add a "Sign in with Claude" button to a web page

These steps cover the sign-in button of Claude Platform OAuth, which is in beta.

**1. Pick the spot.** Find the place where your application already lists its ways to sign in, and put the Claude button next to those options.

**2. Identify the back-end route.** The button links to a route on your own server, the one that starts the sign-in. Anthropic's sample calls this route `/auth/claude`. Whatever route your back end uses to begin the sign-in is the value for `href`.

**3. Add the markup.** The button is an `<a>` element with the class `claude-button`. Inside it, the Claude logo comes first as inline SVG and the words follow. The path data is shortened to `...` here; copy the full value from Anthropic's sample.

```html
<a class="claude-button" href="/auth/claude">
  <svg xmlns="http://www.w3.org/2000/svg" viewBox="0 0 24 24" width="20" height="20" aria-hidden="true">
    <path fill="#D97757" d="..."/>
  </svg>
  Sign in with Claude
</a>
```

**4. Include the styles.** The HTML does not carry the button's look. It depends on Anthropic's button CSS, which holds the rules for `claude-button`, so add that CSS to the page too.

**5. Read the brand terms.** The Linked Identity Terms, at anthropic.com/legal/linked-identity-terms, say how a sign-in button may use the Claude name and logo. The Linked billing button has a separate document for that purpose, the Linked Billing Beta Terms at anthropic.com/legal/linked-billing-terms.